**Get Cost Over Time (`GET /v1/organizations/analytics/cost_report`)**

Get Cost Over Time is a legacy endpoint of the Claude API that reports an organization's cost in USD across a date range. It divides the range into buckets of one minute, one hour or one day, and it can split each bucket by one or more `group_by[]` dimensions, such as model or cost type. Only organizations on a Claude Enterprise plan can call it, and the API key must carry the `read:analytics` scope.

```
GET /v1/organizations/analytics/cost_report?starting_at=2026-03-01T00:00:00Z&group_by[]=model
```